Local requests, like calls to an MCP server running at `http://localhost`, should keep bypassing the proxy after an administrator deploys a proxy address for Claude Desktop local sessions. Four entries take care of that: `localhost`, `127.0.0.1`, `::1`, and `.local`. Any other host that has to skip the proxy, including those a PAC file sends direct, needs its own entry too. All of them go into the `NO_PROXY` variable in Claude Code's managed settings.